# Worked example: inspecting and clicking a small icon with the Messages API browser toolset

Suppose a toolbar in a web page holds an icon too small to read, and the task is to shift-click it. The browser toolset of the Claude Messages API handles this in three actions that share one coordinate system.

**Capture the view.** The `screenshot` action takes a picture of the current browser viewport. Since its one input field, `tab_id`, is optional, the input can be empty:

```json
{}
```

**Enlarge the area.** The `zoom` action returns a cropped screenshot of part of the viewport, scaled up so that small icons, buttons or text can be examined. Its `region` must contain exactly four numbers, ordered [x0, y0, x1, y1], in the viewport-pixel space of a full screenshot:

```json
{ "region": [600, 20, 760, 80] }
```

**Click.** The `left_click` action's `target` is a `BrowserClickTarget`, meaning either a `BrowserCoordinateTarget` or a `BrowserRefTarget` (an element reference). The coordinate form measures `x` from the viewport's left edge and `y` from its top edge, each with a minimum of 0, in the frame of a full-viewport screenshot. The optional `modifiers` string is a key chord held for the duration of the action:

```json
{
  "target": { "type": "coordinate", "x": 680, "y": 50 },
  "modifiers": "shift"
}
```

Other chords include "ctrl+shift" and "cmd+alt". The `right_click` input has the same fields: `target`, `modifiers` and an optional `tab_id`.

Had the icon needed another kind of click, the toolset offers five in total: `left_click`, `right_click`, `middle_click`, `double_click` and `triple_click`. The last two are repeated left-clicks, and a triple click typically selects a line or paragraph. All five act at a coordinate or on a referenced element.